**umask `022` when unpacking self-hosted Claude Managed Agents**

umask `022` is the strictest setting under which to extract the self-hosted Claude Managed Agents release archive for the Docker Compose stack. With a stricter value, the extracted binaries lose their execute permission for other users, and the server container can't start them. To recover, set the umask to `022` and repeat the extraction, replacing `<archive>` with the archive's name without `.tar.gz`:

```bash
umask 022
tar -xzf <archive>.tar.gz && cd <archive>/compose
```